Three tool names, each beginning with `microsoft_`, make up the tool list on the Claude marketplace page at claude.com/marketplace/plugins/microsoft-learn. Two of them end in `search`: `microsoft_docs_search` and `microsoft_code_sample_search`. The remaining one is `microsoft_docs_fetch`. All three are provided by the Microsoft Learn MCP Server, the remote server that brings information from Microsoft's official documentation to AI agents.